**Q: We're replacing `AnthropicFullAccess` with a hand-written policy for the admin who configures Enterprise Frontier Safeguards. Anything outside the Anthropic action namespace that we'd lose?**

Yes, two AWS STS actions. `AnthropicFullAccess` includes both of them, so principals on that policy have them already. A policy you write for Enterprise Frontier Safeguards (beta) setup on Claude Platform on AWS has to grant them itself:

```
sts:GetWebIdentityToken
sts:TagGetWebIdentityToken
```

Grant the pair, since the IAM principal needs both. A custom policy made up only of `aws-external-anthropic` actions is incomplete, no matter how many storage, workspace-policy or compliance actions it allows. If the same admin will attach a customer-managed key to a workspace, that principal also needs the KMS permissions for that key.